`client.Files` is the entry point to the Claude Files API in the Anthropic C# SDK. The Files API is out of beta, so calls through `client.Files` are made with no beta header. This way of calling it needs SDK version 12.41.0 or later. Code written during the beta may still send the header value `files-api-2025-04-14`, and such code can be migrated off that header.